Knowing whether a prompting technique helps, and how large the gain is, requires a number before and after the change. A developer who adds retrieved examples (RAG) or step-by-step reasoning (chain-of-thought) to a Claude classifier can see each technique's contribution by recording accuracy at every stage. The Claude Cookbook's "Classification with Claude" guide stresses this data-driven method over intuition, calling it empirical evaluation, and applies it to its 10-category insurance support ticket classifier.